One shared PHP library serves three internal tools at a freight brokerage, and it gives Claude a fixed token allowance for reasoning on every call. The route planner uses a model older than Claude 4.6, the rate checker uses Claude Opus 4.6, and the new claims assistant uses Claude Opus 5.6. Only the claims assistant fails.

The allowance is budgeted thinking, written `['type' => 'enabled', 'budgetTokens' => N]` in the Anthropic PHP SDK. Support for it falls into three groups:

- **Models older than Claude 4.6:** it is the mode to use.
- **Opus 4.6 and Sonnet 4.6:** it is deprecated.
- **Fable / Mythos 5/5.1/5.2, Opus 4.7+ and Sonnet 5+:** it is removed and returns a 400 if sent.

The route planner keeps its budget. The other two tools move to `thinking: ['type' => 'adaptive']`, where Claude decides when and how much to think.